Your business may be based in one country while an end customer is in another. On that customer's Claude API user profile, the location to report is the customer's, and it goes in `country`. To record the stable identifier that your own systems use for the customer, such as `cust-8f2a1c`, send it as `reference_id`, a field with no uniqueness requirement. Both values are set inside the user profile's `external_user_details` object.